About 1.3 MB, or exactly 1,382,400 bytes, is the memory one raw 1280×720 frame occupies when captured from the Zoom Video SDK. The figure adds up from a 921,600-byte luminance (Y) buffer plus two chrominance buffers, U and V, of 230,400 bytes apiece. For any resolution the total comes from multiplying width by height by 1.5, which is the size rule for the YUV420 (I420) format stated in the Zoom plugin's Raw Video Capture example.